**Q: Reviewing a PR that calls the Claude Enterprise user management endpoints. The author sets `anthropic-version` on some calls and skips it on others. Which is right?**

Ask for it on all of them. The `anthropic-version` header belongs on every request to these endpoints, as in the rest of the Claude API.

On September 1, 2026, the header was added to the guides for the Admin API's Claude Enterprise endpoints (user management and spend limits), the Claude Enterprise Analytics API, and the Compliance API. If the same codebase calls any of those, check that each request there sends `anthropic-version` too.